**Designing an enum for batch outcomes**

*I'm adding a database column for how each request in a Claude Message Batch turned out. I planned on just "ok" and "failed". Enough?*

Two values would lose information, because the Message Batches API has four result types. Once batch processing has ended, every Messages request in the batch has one of them:

- `succeeded`: the request worked, and the result includes the message.
- `errored`: an error occurred and no message was created.
- `canceled`: a user canceled the batch before this request could be sent to the model.
- `expired`: the batch reached its 24-hour expiration before this request could be sent to the model.

Store all four. For cost reporting, note that `errored`, `canceled` and `expired` requests are not billed.